**Q: I'm writing a parser for the Claude API's service account listing. Does it return a plain JSON array?**

It returns an object that wraps the array. A successful response from `GET /v1/organizations/service_accounts`, the List Service Accounts endpoint in the beta organization API, has two top-level fields. The first, `data`, is an array of `BetaServiceAccount` objects, one per service account on the current page. The second, `next_page`, is a string or null: an opaque cursor for the next page, or null if there are no more results.

So your parser should read accounts from `data` and type `next_page` as nullable. Whenever `next_page` holds a string, send it as the `page` query parameter to fetch the following batch.